Say you created a new certificate authority (CA) recently, but one install of your Claude Enterprise MCP tunnel, which uses your own server certificate, still runs a certificate signed by the earlier CA. Fingerprinting the new CA would then point to the wrong entry under **Certificates**, and revoking the earlier CA would fail that install's requests immediately. The file to fingerprint is the `ca.crt` from the CA that signed the `tls.crt` actually deployed there.